**Does killing my Ruby process count as cancelling the batch?**

*Spotted a bad prompt halfway through waiting, so I hit Ctrl-C on the polling script. What's the proper way to call off a Claude API Message Batch?*

Ctrl-C ended your script; to cancel the batch, make the cancel call. In the Claude Ruby SDK you pass the batch's ID to `cancel`:

```ruby
client.messages.batches.cancel(batch.id)
```

That ID is the `id` on the object returned by `client.messages.batches.create`, which is worth storing at creation time because a batch can run for up to 24 hours. If it vanished along with your process, go through your batches with `client.messages.batches.list.auto_paging_each` to find it. Code that reads batch results should also allow for the `:canceled` type, a Symbol distinct from `:succeeded`, `:errored` and `:expired`.